**I turned on tool details in Claude Code expecting complete tool arguments in my logs, but they're cut off, and one says "not recorded". What's going on?**

Setting `OTEL_LOG_TOOL_DETAILS=1` adds `tool_input` to the `claude_code.tool_result` OpenTelemetry event. It holds the JSON-serialized tool arguments, MCP tools included, but not always in full. Values longer than 512 characters, deep nesting and large collections are truncated, and the whole payload is bounded to about 4 K characters.

The placeholder has a different cause. On Claude Code v2.1.332 or later, the `message` argument of `SendUserMessage` and Cowork's `mcp__cowork__send_user_message` appears as `<N chars; not recorded>` unless you include response text. `OTEL_LOG_ASSISTANT_RESPONSES=1` includes it; when that variable is unset, `OTEL_LOG_USER_PROMPTS` decides instead.